To confirm whether a Claude product or API feature qualifies for zero data retention today, read your organization's contract terms or contact your Anthropic account representative. Some published statuses are worded as provisional: Claude for Excel, for instance, is described as "not currently" eligible. The contract and the representative are where Anthropic says the latest information on ZDR eligibility is found.